The text a tool receives is not always the user's original wording. In the Claude Cookbook's multi-document agents example (LlamaIndex, Python, March 2, 2024, configured with `claude-opus-5-5`), the user asked "Who and when was Houston founded?", and the Houston `ReActAgent` sent its retrieval tool, `vector_tool`, the rephrased "Who founded Houston and when was it founded?". The rewritten question travels under the key `input` in a dictionary. In the printed trace, that dictionary is labeled Action Input.

```python
response = query_engine.query("Who and when was Houston founded?")
# Action Input: {'input': 'Who founded Houston and when was it founded?'}
```